**Is there a way to see all the sessions my agents have run through the Claude API?**

Yes. The Claude API's Managed Agents beta has a List Sessions endpoint, `GET /v1/sessions`. Called with no query parameters, it returns a paginated list of session objects, newest first, leaving out archived sessions. Every query parameter is optional, so you add only the filters you need: by agent (`agent_id`), deployment (`deployment_id`), attached memory store (`memory_store_id`), status (`statuses[]`) or creation time (the four `created_at[...]` parameters). Results arrive in a `data` array along with `next_page` and `prev_page` cursors for moving between pages. Send the beta header `anthropic-beta: managed-agents-2026-04-01` with the request.